What can a platform add so that email isn't its only warning of a broken key or bucket? With Enterprise Frontier Safeguards (EFS), one measure sits on the customer's side: anyone with their own bucket is asked to watch that new objects continue to arrive. Fixing a failure uses the ordinary recovery process for a failed key or a failed bucket. The other detection measure, offered on Claude Platform, is subscribing to encryption key events and customer-owned storage events.